**Our admins switched off scheduled tasks in Claude Desktop, so I figured Cowork reminders are completely dead for us. Is that right?**

Not entirely. One kind survives: a reminder that you set from the menu of a thread in a Cowork project. That option exists when your organization deploys Claude Desktop with its own model provider and has turned on the project coordinator, the setting that gives a project its threads. Claude delivers such a reminder in the project's chat, and its message appears in a box. While scheduled tasks are off for your organization, every other reminder stays silent, so asking Claude in a conversation to remind you won't work. Set the reminder from the thread's menu instead.